A job board turns thousands of free-text postings into rows with a title, location and salary. Downstream code breaks whenever the model adds a helpful extra field or comment, so the developer has built a cleanup script that strips surprises. She is weighing Claude Sonnet 5 for the job.

The fit is good. Claude Sonnet 5 reads prompts literally and does not infer requests that were not made, and the upside of that literalism is precision. It generally performs better for structured extraction, for pipelines where predictable behavior is wanted, and for API use cases with carefully tuned prompts.

The same trait means the prompt must list everything needed, with its scope spelled out:

```text
For every posting in the batch, extract title, location and salary.
```

Claude Sonnet 5's literal reading is most pronounced at lower effort levels.